# Four Virtual Devices Compared: Zoom Video SDK for Windows

The Windows API reference in the partner-built Zoom plugin (GitHub repository anthropics/knowledge-work-plugins) groups four interfaces under virtual devices. Three of them receive a sender object for pushing media out, while the speaker receives audio.

| Interface | Sender object | Callbacks |
|---|---|---|
| `IZoomVideoSDKVirtualAudioMic` | `IZoomVideoSDKAudioSender*` | `onMicInitialize`, `onMicStartSend`, `onMicStopSend`, `onMicUninitialized` |
| `IZoomVideoSDKVirtualAudioSpeaker` | None | `onVirtualSpeakerMixedAudioReceived`, `onVirtualSpeakerOneWayAudioReceived`, `onVirtualSpeakerSharedAudioReceived` |
| `IZoomVideoSDKVideoSource` | `IZoomVideoSDKVideoSender*` | `onInitialize`, `onPropertyChange`, `onStartSend`, `onStopSend`, `onUninitialized` |
| `IZoomVideoSDKShareSource` | `IZoomVideoSDKShareSender*` | `onShareSendStarted`, `onShareSendStopped` |

**When the sender arrives.** The microphone gets its sender in `onMicInitialize(IZoomVideoSDKAudioSender* sender)`, and the video source gets its sender in `onInitialize`. The share source has no initialization callback, so its sender comes with `onShareSendStarted(IZoomVideoSDKShareSender* pSender)`.

**Capabilities.** Only the video source is passed `VideoSourceCapability` values. `onInitialize` supplies a list of supported capabilities (`supportCapList`) and a suggested one (`suggestCap`), and `onPropertyChange` takes the same two arguments.

**What is sent.** Microphone audio goes through `Send(char* data, unsigned int dataLength, int sampleRate)`, which returns a `ZoomVideoSDKErrors` value. Shared content goes through `sendShareFrame`, in one of two forms: a single frame buffer with width, height and frameLength and no rotation argument, or separate Y, U and V buffers with width, height, frameLength and rotation.

**What is received.** All three speaker callbacks pass an `AudioRawData*`, the SDK's raw audio object. The one-way callback is the only one that also passes an `IZoomVideoSDKUser*`.